A board game publisher needs two documents in order: a rulebook, then a quick-reference card drawn from it. The developer's first draft fires both jobs at one session back to back.

Claude Managed Agents (beta) handles each document as an outcome, which is a `user.define_outcome` event with a description and a rubric that a separate grader scores. A session runs one outcome at a time, so the jobs have to be chained. The client sends the rulebook outcome and waits for a terminal `span.outcome_evaluation_end`, meaning a `result` of `satisfied`, `max_iterations_reached`, `failed` or `interrupted`. A `needs_revision` result isn't terminal, because the agent starts another iteration. Only after a terminal result does the client send the next `user.define_outcome` for the card.

The session retains its history across chained outcomes, so the work on the rulebook is still there when the card is written.